**Scheduling Claude Code work that outlives a session**

Work that has to keep its schedule no matter which Claude Code session exists should be set up as a cloud scheduled task, as a Desktop scheduled task, or in GitHub Actions. All three survive independently of any session. The in-session option behaves differently: its tasks are tied to one session and come back on `--resume` or `--continue` only if they are unexpired and not among the exceptions. That session-scoped option is `/loop`.